**Building longer conversations with Claude on Amazon Bedrock**

Extending an exchange with Claude on Amazon Bedrock beyond one turn involves chaining multiple requests and alternating between what you send and what the model produced. That is easy because both sides share one standardized structure, made of a `role` and a `content` list. Your input uses the role `"user"`, while the reply comes back in an identical shape with the role `"assistant"`, which is the assistant message.